Tool Runner, part of the SDK for the Claude API, is the recommended choice for most applications that use tools. When a Claude response contains multiple tool calls, it handles them and formats the results, so the developer does not write that logic. Handling parallel tool calls manually is meant for cases that need direct control over how the calls run, for example custom batching, ordering, or error handling.